A hardware store's product-support agent should consult the manufacturers' manuals online and nothing else. Its developer assumes that choosing any network setting for the sandbox will fence in the agent's browsing. In Claude Managed Agents that holds for one setting only. The environment config, which defines the sandbox and is reusable across agents, has a `networking` setting, and among its choices only `limited` restricts the `web_search` and `web_fetch` tools. Under `limited`, those tools are confined to the hosts named in `allowed_hosts`.

So the developer sets `networking` to `limited` explicitly and lists each manufacturer's host in `allowed_hosts`. The list must not be empty: when `allowed_hosts` names no hosts, the two tools return no page or search result. The `unrestricted` choice is meant for an agent that must reach hosts that cannot be listed in advance.